**`reference_id` is a label, not a uniqueness check**

`reference_id` carries your own customer ID on a user profile, the record in your organization that stands for a customer in Linked billing (Claude Platform OAuth, beta). It doesn't make profile creation safe to repeat. Each create request yields a new profile, even when the `reference_id` matches one sent before. Create the profile a single time, then save the `id` from the response, such as `uprof_01HV9Z`, with the customer's record.